Jun, a customer support lead, wants a recurring roundup of unresolved questions. His first draft says only "send us updates regularly," which leaves open what Claude should read and when.

In Claude Tag, recurring work that Claude runs on a schedule is called a routine, and setting one up takes one message to @Claude. That message should say what Claude should read, what to look for, what to post, when to run (day and time), the format, and what to do when there is nothing to report.

Jun rewrites his request to cover all six:

```
@Claude every Monday at 8am, read last week's messages in this channel, look for customer questions that got no answer, and post them as a numbered list with links. If there are none, post nothing.
```